**Q: I want bot-authored PRs to need fewer approvals in Claude Approvals. `ANY pr/authors` seems like the natural choice. Any reason not to?**

A: Yes, use `ALL` there. The facts `pr/authors` and `pr/approved_by` are lists, so a condition in `.claude/approvals.yml` puts `ANY` or `ALL` before them. When the condition makes the verdict lighter, write `ALL pr/authors`, since with `ANY` a single listed author relaxes the rule for everyone else's commits. When the condition makes the verdict stricter, write `ANY pr/authors`, since with `ALL` one unlisted author switches the condition off.

```yaml
    verdict: { claude: comments, seats: 2 }
    override:
      - { if: "ALL pr/authors = bot:dependabot", verdict: { claude: comments, seats: 1 } }
```

To test for an empty list, leave out both words, as in `"pr/approved_by = empty"`.